**Q:** If one of my forty hostnames is bad, how do I find which one? I'm configuring `web_fetch` for Claude Managed Agents, and I assumed bad entries were dropped quietly.

**A:** They aren't dropped. An entry that breaks the domain list rules fails the request with a 400 `invalid_request_error`. This check runs when you create or update an agent, and when you create or update a session with a request that supplies `tools`. The error message identifies the list and the position of the bad entry, counting from zero:

```
allowed_domains.0: IP addresses are not supported...
```

Here `.0` is the first element of `allowed_domains`, so the third element would appear as index 2. Use the list name and index to look the value up in the array you sent.